`--profile` is stricter than `ANTHROPIC_PROFILE` about missing profiles in the latest Claude Platform `ant` CLI. For API requests with no key or token piped to the command:

| Profile state | Named by | Result |
|---|---|---|
| Doesn't exist | `--profile` | Requests fail |
| Doesn't exist | `ANTHROPIC_PROFILE` | Requests fail unless `ANTHROPIC_API_KEY` or `ANTHROPIC_AUTH_TOKEN` is set |
| Signed out, with no federation settings | `--profile` | Requests fail |

A profile is a named, stored sign-in, and a signed-out one has had its stored credentials removed.